**Code Review: Shipping a New Version of a Custom Desktop Extension for Claude Desktop**

A Team plan organization has a custom desktop extension, packaged as an MCP Bundle (`.mcpb`), on its desktop extension allowlist, which Owners and Primary Owners of Team and Enterprise plans manage. The two relevant fields of the currently uploaded `manifest.json` are:

```json
{
  "name": "inventory-lookup",
  "version": "1.0.0"
}
```

The proposed update changes both:

```json
{
  "name": "inventory-lookup-v2",
  "version": "1.1.0"
}
```

**Blocking: restore the name.** Changing `name` creates a new custom desktop extension rather than a new version of the existing one. An update must leave that value untouched.

**Approved: the version.** The update candidate's `version` has to be incremented from the version currently uploaded, and it is. The corrected fields:

```json
{
  "name": "inventory-lookup",
  "version": "1.1.0"
}
```

**Release step.** Nobody has to remove and reinstall the extension. In the custom upload pane, open the kebab menu, select "Upload new version", and upload the new file.

**If a separate extension is ever intended.** A different extension needs its own `name`, and that value must not overlap with any existing MCPB, since names for distinct MCPBs and desktop extensions must be unique.

**Reply to the author's question about sharing.** A custom extension that is allowlisted is scoped to our organization, so it can't be used across other organizations.